A column headed "correct answer" drives the scoring for a Claude-powered real-estate listing writer, and nobody on the team remembers who filled it in. They are about to compare the current model with a replacement.

In an eval for a Claude app, those entries are the expected outputs, also called gold. Reference-match scoring grades each output by how well it matches the gold, so provenance has to be established by asking the app's owner. Were the entries human-written, human-verified, or a model's outputs, and if a model's, which model?

Gold derived from a model under comparison makes reference-match scoring reward imitation of that model. The risk applies especially to the incumbent in a migration, as it would here if the column holds the current model's old listings. The remedies are a rubric, a pairwise judge, or human verification of a sample first.